An IT manager at an insurance brokerage faces a board member who argues that ordinary employees lack the expertise to be trusted with AI, so access should stay closed. She wants a comparison that makes the objection easy to examine.

Seth Hain, Epic's SVP of R&D, offered one at Anthropic's "The Briefing: Enterprise Agents." He asked listeners to imagine a hypothetical organization saying, "We don't really give Excel out to our employees—we don't trust that they have enough understanding of math and stats to be able to use it to analyze data, so we don't provide it to them." Hain said he thought everybody would agree such a policy is not a recipe for long-term success, and added, "The same goes for AI." The analogy supported his advice to remove unnecessary roadblocks from governance processes.